A contractor inherited a shell script that is supposed to pull a university's Claude-made pages into a catalog. The previous author pasted the secret key directly into the command, and she wants it out of the file. The script calls List Code Artifacts in Anthropic's Compliance API, `GET /v1/compliance/apps/code/artifacts`, which lists Artifacts owned by organizations under a parent organization. The documented example reads the Compliance API key from an environment variable and passes it as a bearer token in the `Authorization` header:

```bash
curl https://api.anthropic.com/v1/compliance/apps/code/artifacts \
    -H 'anthropic-version: 2026-10-21' \
    -H "Authorization: Bearer $ANTHROPIC_COMPLIANCE_API_KEY"
```

She sets `ANTHROPIC_COMPLIANCE_API_KEY` in the job's environment and keeps double quotes around that header so the shell substitutes the value. The endpoint also lists an optional `x-api-key` header, which the example does not use.